**`resource_details` and `actor` shapes**

`resource_details` takes one of two forms in a leaf (log entry) of the beta Access Transparency transparency log on the Claude Compliance API. When the served event carries it, the leaf holds an object with exactly `type`, `id`, and `parent`, and `parent` is always `null`, even if the feed left it out:

```json
"resource_details":{"id":"msg_01HXAMPLE12345678","parent":null,"type":"message"}
```

When the event omits it or serves `null`, as many access events do by carrying none, the whole value is `null`. `actor` works likewise, with exactly `type` and an always-`null` `email_address`.